**Q: Can I make the agent aware of a token limit so it spreads out its tool calls sensibly? Also, is there an exported type for effort values? I'm using the Claude Agent SDK for TypeScript.**

Version 0.2.84 of the Claude Agent SDK for TypeScript addressed both. It added the `taskBudget` option for API-side token budget awareness, which allows the model to pace its tool use within a token limit.

It also exported the `EffortLevel` type so that consumers can reference effort values directly. In that release the type was:

```ts
'low' | 'medium' | 'high' | 'max'
```

Those four values describe the type as of 0.2.84, so check the definition in your installed version before treating the list as complete.